**Q: I kicked off a long refactor in Claude Code on the web and now I have to catch a train. If I shut my laptop, does the whole thing die?**

No. What you started at claude.ai/code is a Claude Code cloud session, which runs on cloud infrastructure rather than on your laptop, so it keeps working after you close the lid. You can check on it or steer it from any device, which means you can follow its progress from your phone on the train. This applies to cloud sessions. A session in your terminal, your IDE, or the Desktop app with **Local** selected runs on your own machine instead.